Adding, editing, or removing the skills, plugins, and connectors that a Claude Enterprise organization shares is work that a member with the "Custom" role can take on without being an Owner. The custom role must have the Libraries admin permission at Manage, a level that brings directory management along with it. Someone who only needs to look at organization plugins and skills, marketplaces, publish requests, and connectors can be given Libraries at View, which permits no changes.